**Wanting to fix a teammate's wording**

A sales development rep named Marcus uses an outreach setup that his manager built and shared with him in Claude. One instruction produces emails that are too long, and he can't find any way to edit it.

The setup is a shared Claude plugin (a bundle of skills, connectors and sub-agents), and shared plugins are view-only. On Team and Enterprise plans, a recipient can enable and use a shared plugin but can't edit its contents.

Marcus has two options: ask the person who built the plugin to change it, or build his own version. If his manager makes the change, she doesn't need to send anything again. When the owner updates a shared plugin, recipients automatically get the updated version at next use.